**Can I pass both `before_id` and `after_id` to get a range of invites?**

*Raw HTTP, Claude Enterprise, `GET /v1/organizations/invites`. I'd like everything between two IDs in one big request.*

A request takes at most one of `before_id` or `after_id`, never both. Member and invite lists in the Admin API use ID-based pagination: you send `limit`, which defaults to 20 and tops out at 1,000, plus one of those two parameters if you need it. Each response includes `first_id` and `last_id`, the values you page with, and `has_more`. Keep requesting until `has_more` is `false`, or stop in your own code once you reach the second ID. Group and custom-role lists work differently and use an opaque cursor.